Showing Claude a finished answer demonstrates the format that a ticket router expects. When a classification prompt contains a few sample support requests, each followed by its one-sentence summary in `<summary>` tags and its label in `<intent>` tags, classification becomes more accurate and more consistent. Anthropic's example routing prompt marks most of its samples as numbered input and output pairs, among them a thank-you note from a family and a complaint about pop-up ads. The name for this practice is few-shot prompting.